An `anthropic_federation_issuer` for GitHub Actions should be imported, not created, when the organization already has such an issuer on the Claude API. Bring the existing one under the Anthropic Terraform provider and set `name` to the name it already carries. One restriction remains after the import: if the issuer backs a federation rule with the `org:admin` scope, later changes to the issuer are made in the Claude Console.